**Must every single customer on my platform have a user profile, or just some?**

**Answer:** On Claude Platform, the requirement follows whom each request serves. A user profile lets Anthropic separate one end customer's requests from the others under your organization, and two groups always need one:

- end customers who get zero data retention (ZDR) from you on certain models
- end customers who use an Anthropic program through your platform, the Cyber Verification Program being one example

For the rest of your end customers, profiles are required if Anthropic has told you that your platform must use them. If you haven't been told, check with your account team, or with Anthropic support if you don't have one.